Reviewing the file edits from Claude's last turn in Claude Code, one diff after another, is the job of an example plugin in the anthropics/claude-code-playground repository on GitHub. The plugin illustrates a particular design: record tool calls, leave them unchanged, and provide a pane with buttons to look back over them afterwards. Such plugins, which carry a hooks module and can draw their own UI, are called mods. This one is named Replay Theater, and its files sit in `claude-code/mods/replay-theater`.